Protecting the SDK Secret is the reason that cobrowse tokens must be signed on a server, a rule that the Zoom plugin's get-started guide labels critical. The server base64url-encodes the header and the payload, joins them with a dot, and computes `HMACSHA256(base64UrlEncode(header) + '.' + base64UrlEncode(payload), ZOOM_SDK_SECRET)`. The API Secret is the wrong credential for this step; JSON Web Tokens for the Zoom Cobrowse SDK use the SDK Secret.